**Creating databases, apps and reports in Fibery from Claude**

Setting up a Fibery workspace involves making databases, entities, automations, custom apps and reports. Tools named for each of these are available to Claude: `create_databases`, `create_entities`, `create_automation`, `create_custom_app` and `create_report`. A further tool, `create_custom_app_dev_token`, sits beside the custom app tool. All six appear in the tool list of the Fibery plugin in the Claude marketplace.